A backend engineer at a regional bank, Tomasz, keeps finding that the coding agent he works with produces reasonable code that ignores how his organization actually does things. He wishes the agent could work from what his company already knows.

One plugin in the Claude marketplace is aimed at this gap. AWS Context, made by Amazon Web Services, is described in its listing with the words "Ground coding agents in your organization's knowledge with AWS Context". Grounding here means tying the agent's work to the organization's own knowledge. The listing says the plugin does this through the organization's agent context graph, from which it retrieves. That description is the listing's own claim about the plugin. Tomasz can find the entry at claude.com/marketplace/plugins/aws-context, where it is labeled "Anthropic verified".